**`reply_mode` writes that fail because the channel has no storage for them**

`reply_mode` tells Claude Tag how Claude takes part in a Slack channel, but not every channel can store it. The group that can't may include a channel stored under an Enterprise Grid's ID. For these channels, the mode that people choose in Slack stays in effect. The Claude Tag API, in beta for Claude Enterprise organizations, returns `400` to a request that sends them any reply mode other than `null`.